**Troubleshooting a company newsletter made with Claude**

**Claude has no company material to draw on.** Check the setup first. Claude needs access to your workspaces, and the required step is to enable the Slack connector along with the Google Drive and Gmail integrations under Settings > Connectors.

**The digest feels incomplete.** Look at which sources Claude can reach. Complete coverage comes from pairing Google Drive documents with Gmail and Slack discussions, because that mix holds formal and informal information alike. If news you want included lives somewhere else, add that source for a fuller view.

**The layout looks plain.** Basic formatting is what Claude may fall back on when a prompt says nothing about design. Add descriptive wording, for example "print-like typography" or "institutional publishing elements". Such descriptions prompt Claude to mimic digital publications and online news sites.

**Trends are hard to see.** Send a follow-up prompt that asks for visualizations made with Chart.js, a charting library, and say which chart type suits which purpose: line charts for trends and bar charts for comparisons. Possible subjects include customer sentiment (positive versus issues) over four weeks, features shipped per week, and the pipeline broken down by stage with values.

**A colleague was invited to the newsletter but has no Claude account.** An artifact, such as the interactive HTML digest Claude creates, can be shared with a link, but the people you invite need a Claude account.

**A reader asks for a change.** Return to the conversation and ask Claude to update the artifact.